# Test plan for a Python wrapper around the Managed Agents threads API

A wrapper over the thread calls of Claude Managed Agents (beta) is small enough to test completely. A thread is the event stream of one agent within a session, and the API offers five operations on threads. The Python SDK groups them under `client.beta.sessions.threads` and adds the `managed-agents-2026-04-01` beta header by itself.

**Suite 1: routing.** Record the request that each SDK call produces and assert the method and path.

| SDK call | Expected request |
|---|---|
| `.list(session_id)` | `GET /v1/sessions/{sid}/threads` |
| `.retrieve(thread_id, session_id=...)` | `GET /v1/sessions/{sid}/threads/{tid}` |
| `.archive(thread_id, session_id=...)` | `POST /v1/sessions/{sid}/threads/{tid}/archive` |
| `.events.list(thread_id, session_id=...)` | `GET /v1/sessions/{sid}/threads/{tid}/events` |
| `.events.stream(thread_id, session_id=...)` | `GET /v1/sessions/{sid}/threads/{tid}/stream` |

One further assertion is cheap: exactly one row uses `POST`, and it is archive.

**Suite 2: argument order.** Only `.list` takes the session id as its positional argument. The other four take the thread id first and the session id as the `session_id` keyword, so include a case that would fail if the wrapper swapped them.

**Suite 3: stream exit.** The function under test drains one thread's stream:

```python
def drain(client, session_id, thread_id):
    events = client.beta.sessions.threads.events.stream(
        thread_id, session_id=session_id
    )
    for event in events:
        if event.type == "session.thread_status_idle":
            return event.stop_reason
```

Feed it a fake sequence with extra events after `session.thread_status_idle` and assert that none of them is read. Then assert that the `stop_reason` reaches the caller. It has the same shape as the one on the session-level `session.status_idle` event and needs the same inspection, since a thread may be idle because it awaits input or because the session's budget paused it (`budget_reached`).